# Troubleshooting: attributes missing from an `agent.stream` span

These entries apply to the Claude for M365 add-in (Excel, PowerPoint, Word, Outlook) when it sends traces to a custom OpenTelemetry collector, a capability for Claude Enterprise organizations and for direct-provider deployments on Amazon Bedrock, Google Cloud Vertex AI, Microsoft Foundry, or an LLM gateway. `agent.stream` is the span for one model API call of the main conversation.

**There are no cache token counts.** The add-in requests prompt caching on every call, so the absence does not mean that it skipped the request. `cache_read_tokens` and `cache_creation_tokens` come from the provider's response, and the add-in omits them when the provider returns none.

**`request_id` is absent.** The attribute is not set when the call fails. Read `error.name` on the same span.

**`request_id` does not match the `request-id` response header.** The two are different values. The attribute holds the `id` field of the message that the provider returned.

**Claude's reply is not on the span.** `response`, a content attribute holding the reply's text blocks truncated to the attribute size cap, is sent only when an administrator-managed settings document delivers the collector, as Claude for Government does. In that case the add-in includes only the content categories that the administrator selected. `response_chars`, the full reply length in characters, is sent with `response` and has the same condition.

**`error.name` is set, but no provider fault is known.** On failure the attribute carries the exception class name, and two values come from the user or the add-in:

| Value | Cause |
| - | - |
| `APIUserAbortError` | The user stopped the call |
| `Aborted` | The add-in abandoned the call to retry it, because the conversation was reset, or because the task pane closed or reloaded |